The audit for a host that must stay blocked everywhere in Claude Tag has four parts. Review the allow entries of every Bundle, counting wildcard hosts like `*` and `*.example.com`. Review the credentials of every Bundle too. Open each channel's own Bundle in claude.ai, since the Claude Tag API (beta, Claude Enterprise organizations only) can't read it. Finally, check each channel's environment, which controls some requests that domain entries, the Bundle's allow and block rules, don't cover. A workspace block alone is not proof, because a channel-level allow overrides it.